**Too much reading before a council meeting**

The night before a town council vote, Tobias, a part-time councillor, faces a 60-page planning report, three news stories about the proposed car park, and a long email exchange between two residents' groups. His usual method is to skim the first line of every paragraph and hope that nothing important sits in the middle.

Summarizing text is a job for Claude, Anthropic's AI assistant. Claude is great at generating concise summaries of long material, including articles, news stories, documents, conversations, and even books. Tobias can give Claude the planning report and ask, "Summarize this document concisely." He can do the same with each news story, and the residents' email exchange counts as a conversation that Claude can condense too. When a colleague later recommends a whole book on town planning, that is also a kind of text Claude can summarize.